The `groups` list is an optional field on Claude apps gateway upstreams, the destinations to which the gateway sends developers' requests. Claude Code 2.1.314 added it on October 30, 2026. With the list in place, the gateway sent only developers in the named IdP (identity provider) groups to that upstream. The limit covered failover too, so a developer outside the listed groups was not sent there even then.